Availability in both AWS Bedrock and Google Cloud, together with performance, was key when Coinbase picked an AI model, by the account of its Senior Engineering Manager Varsha Mahadevan. The cryptocurrency exchange ran internal tests, and Mahadevan said that Claude outperformed all competitors in them. Anthropic's case study sums up the three grounds for selecting Claude as performance, flexibility across multiple clouds, and security features.